Two categories of breaking change may appear in the Anthropic Go SDK for the Claude API without a major version bump: edits to internals that are technically public yet never intended or documented for outside use, and edits that the vast majority of users aren't expected to be affected by in practice. Either may be released as a minor version. This is why the package is described as generally following SemVer, the semantic versioning conventions, with exceptions.